Claude Managed Agents, currently in beta, includes multiagent orchestration, a way for a single agent to coordinate with other agents inside one session in order to finish complex work. The agents involved can run at the same time, and every one of them keeps an isolated context. That arrangement helps raise the quality of the output, and it can also shorten the time the job takes to complete.